**Planning Claude tool use in a Rust project**

A team building a Rust agent on the Claude API should expect to write the tool-use cycle themselves: send a request, run whichever tool Claude asks for, return the result, and repeat. This approach is called the manual loop, and for the Rust SDK it is the required one. The helper that automates these steps in other languages, such as Python's `client.beta.messages.tool_runner` or Go's `client.Beta.Messages.NewToolRunner`, is the beta tool runner, and the Rust SDK doesn't have it.